Resuming a `pause_turn` stop on a Claude API message thread (beta) takes an empty continue request, plus a replay of the full conversation if that request gets a 404. The SDK thread helper handles both steps. All you do is invoke its send method without passing any messages. Ruby calls it `send_message()`, Go and C# call it `Send()`, and Python uses `send()`, shown here on a helper named `thread`:

```python
thread.send()
```